The `container` parameter takes an object rather than a bare ID when a Claude API manual loop reuses a code execution container together with Skills. The object has two keys: `id`, the last `container.id` received from a response, and `skills`, the list of Skills. In Python, with `container_id` and `skills` already set:

```python
response = client.messages.create(
    model="claude-opus-5-6", max_tokens=16000, messages=messages, tools=tools,
    container={"id": container_id, "skills": skills},
)
```

Leaving the ID out makes a resumed turn run in a new container, where files written before the pause are gone.